**Redeeming a `fallback_credit_token` on Claude Opus 4.8**

The `fallback_credit_token` returned in `stop_details` of a blocked Claude Fable 5 request is redeemed in client-side fallback through three steps:

1. Send the follow-up Claude Opus 4.8 request with the beta header `anthropic-beta: fallback-credit-2026-06-01`.
2. Pass the token as the top-level `fallback_credit_token` parameter.
3. Keep `system`, `messages` and `tools` exactly identical to the blocked request.

The prefix that was cached on the Fable 5 request is then billed at the cache-read rate, not as a cache write. The switching cost is refunded.